Priya leads a five-person mobile team and loses most of Friday afternoon to the weekly status. She scrolls back through the team's channel, opens the tracker in another tab, and pastes pieces of both into one message. Nothing in it is new, because every item was already written down somewhere.

Claude Tag fits this job. With Claude Tag in the team's channel and the team's tracker connected, Priya can set up a routine, which is work that Claude repeats on a schedule. Claude then gathers the week's information at the scheduled time and posts a draft digest in the channel. Priya needs both pieces in place first: Claude Tag in the channel and the tracker connected. The post is a draft, so teammates can reply with corrections before she forwards it.